**My plan: clear the budget on a Managed Agents session to get through an expensive step, then put a cap back on. That works, right?**

No, the second half of that plan fails. In Claude Managed Agents (beta), removing a session's budget, its hard spend ceiling, can't be undone. After you update the session with `"budget": null`, it cannot be given a new budget.

To keep a cap in place, change the budget instead. Update the session with a higher `max_list_cost` that leaves room for the expensive step. You can lower it again later, provided that the new value is strictly greater than the list cost the session has consumed by then. Deployments differ on this point: a deployment's budget can be cleared and set again later.